The volunteer who cuts releases for an open-source library keeps forgetting whether she ran the tests before packaging. She wants the steps fixed in order, with a summary at the end.

The "Multi-Script Workflow" example in the plugin-dev plugin's command-development skill, `commands/release.md`, is a Claude Code plugin command that runs bundled scripts sequentially in numbered steps. The version arrives as `$1`, and the frontmatter sets `allowed-tools: Bash(*), Read`.

```markdown
**Step 1 - Pre-release validation:**
!`bash ${CLAUDE_PLUGIN_ROOT}/scripts/pre-release-check.sh $1`

**Step 2 - Build artifacts:**
!`bash ${CLAUDE_PLUGIN_ROOT}/scripts/build-release.sh $1`

**Step 3 - Run test suite:**
!`bash ${CLAUDE_PLUGIN_ROOT}/scripts/run-tests.sh`

**Step 4 - Package release:**
!`bash ${CLAUDE_PLUGIN_ROOT}/scripts/package.sh $1`
```

Only the test script runs without the version. Claude is then asked to review all step outputs and report any failures or warnings, the build artifacts location, a test results summary, next steps for deployment and a rollback plan if needed.